**Arithmetic drill: one long prompt prefix on Claude Haiku 4.5, priced four ways**

Take a 50,000-token product manual that a help-desk assistant sends to Claude Haiku 4.5 ahead of each customer question. Prices are quoted per million tokens (MTok), so the manual counts as 0.05 MTok. Prompt caching has its own rates for writing tokens to the cache and for reading them back.

| How the 50,000 tokens are billed | Claude Haiku 4.5 rate | Cost |
| :-- | :-- | :-- |
| Ordinary input | $1 / MTok | $0.05 |
| 5-minute cache write | $1.25 / MTok | $0.0625 |
| 1-hour cache write | $2 / MTok | $0.10 |
| Cache read | $0.10 / MTok | $0.005 |

Ten requests that each send the manual as ordinary input cost $0.50 for those tokens. If one request is billed as a 5-minute write and nine as reads, the total is $0.0625 + $0.045 = $0.1075. With a 1-hour write in its place, the total is $0.10 + $0.045 = $0.145.

Output is charged separately at $5 per million tokens, so ten answers of 400 tokens each add $0.02. The Batch API halves both base prices for Claude Haiku 4.5, which brings input to $0.50 and output to $2.50 per million tokens.

Do not copy the $0.10 read rate into an estimate for another Claude model, because what a cache read costs depends on the model. Claude Haiku 4.5 is a legacy model, and an estimate for Claude Haiku 5.5, the current Haiku model, needs that model's own rates. The full price list, with batch discounts and prompt caching rates, is at https://platform.claude.com/docs/en/about-claude/pricing.